Eight Claude SDK versions changed the beta header that they attach to every Claude Managed Agents memory store call, according to the July 2, 2026, release note: CLI (1.16.0), C# (12.35.0), PHP (0.36.0), Ruby (1.55.0), Java (2.48.0), Go (1.56.0), TypeScript (0.110.0), and Python (0.116.0). They stopped sending `managed-agents-2026-04-01` on those calls. Code that set `betas` itself had to substitute the new value for the old one rather than list two. The value these versions sent was `agent-memory-2026-07-22`.